Missing search results in a Claude Enterprise organization with a customer-managed encryption key (CMEK) can trace back to when the content was added. There are two date-related possibilities. The content may have been added on the same day as the key. Alternatively, if the key was added before December 10, 2026, the content may date from the period between key setup and that day. In either situation, the content might be missing only until it's next updated.